The design-playground template is one of four templates in the playground skill of Anthropic's Playground plugin. It is meant for visual design decisions, and the areas it covers are components, layouts, spacing, color, and typography. The playground itself is a self-contained HTML file in which a user adjusts controls, sees a live preview, and copies out a prompt.